**Memory tool data handling status: does it cover every Claude endpoint?**

No, it names exactly one. The applicable endpoint is `/v1/messages`, the Messages API endpoint, used with the `memory` tool. That tool is the client-side feature through which Claude saves files and reads them back in later conversations. For such requests, the tool is eligible for zero data retention, subject to restrictions for Covered Models, and it is HIPAA eligible. No second endpoint is listed as applicable, so the memory tool's status tells you nothing about calls that go to any other path.